Because the Claude API leaves your messages as you sent them, thinking blocks ignored on one turn are still there for the next. Suppose Claude Fable 5.1 wrote two blocks of reasoning, then Claude Opus 5.5 took a turn. Claude Opus 5.5 can't read those two, so it replies without them and contributes a third block. When Claude Fable 5.1 resumes, it reads all three, since the drop didn't count as altering the conversation. Preserved thinking keeps both models' blocks valid in this way.